"Quote generation" is the fourth task in the car insurance example from Anthropic's customer support agent guide, and it consists of four steps for Claude:

1. Ask appropriate questions to determine quote eligibility.
2. Adapt the questions based on how the customer responds.
3. Submit the collected information to the quote generation API.
4. Present the provided quote to the customer.

The API produces the quote, and Claude reaches that API through tool use.